**Q: What does Sahil Lavingia think AI will do to creative jobs?**

Lavingia, founder and CEO of the creator e-commerce platform Gumroad, expects those jobs to move up a level. In Anthropic's case study on Gumroad's use of Claude he predicted: "I don't think artists, writers, and engineers will be 'unemployed' by AI. Instead, they'll be promoted to directors, editors, and product managers." He called this "an exciting future for humans who enjoy being creative and thoughtful," a description he applied to everyone Gumroad hires. The statement is his personal forecast, and it reflects the future he envisions, in which AI empowers human creativity instead of replacing it.